Mapping the onboarding of a mobile-app security tester, a UX designer draws a final arrow from Anthropic's portal back to the product's dashboard. A developer checks whether that arrow exists.

It doesn't. When an end customer opens a Claude Platform enrollment link and links their user profile to their Anthropic organization, the Verification Portal confirms with **Profile linked**, and the customer stays in the portal. There they can view the programs available to their organization, and apply for them. The confirmation offers **View programs** and **View linked accounts** buttons. The portal doesn't send the customer back to the product, and linking doesn't approve anything by itself. The designer replaces the arrow with a note in the product's own interface that asks customers to return when they have finished.